**The standard attributes on Cowork monitoring events**

Cowork can export activity events to an organization's OpenTelemetry (OTel) collector. Monitoring is available on Team and Enterprise plans, and sessions that run on a user's computer need Claude desktop app version 1.1.4173 or later. Each event type adds its own fields to a shared set of eight standard attributes.

Two of the eight describe where the work happens. `workspace.host_paths` is a string array that lists the paths of the folders the user connected to the task. `terminal.type` gives the terminal type, and for Cowork its value is `non-interactive`.

Two more identify the session and the installation. `session.id` is the unique session identifier. `user.id` is an anonymous device/installation identifier, and its value can change during a cloud session.

The remaining four are the account attributes:

- `organization.id` is the organization's UUID.
- `user.account_uuid` is the UUID of the user's account.
- `user.account_id` is the account ID in tagged format, such as `user_01BWBeN28...`. This format matches Anthropic admin APIs.
- `user.email` is the user's email address, which can be absent in a cloud session.

These four account attributes appear on first-party deployments only. A third-party deployment sends none of them. Its export identifies the signed-in user through a resource attribute named `enduser.id` instead.

One further resource attribute is present on all deployments, first-party and third-party alike: `process.owner`. It holds the operating-system login name and is standard OpenTelemetry process metadata.